**Before and after Replit Agent 4: a comparison**

Anthropic's case study of Replit contrasts earlier ways of building software with Agent 4, Replit's Claude-powered AI agent. Each row notes whose claim it is.

| Topic | Point of comparison | With Agent 4 | Claimed by |
|---|---|---|---|
| Application development time | Days | Under an hour | The case study |
| Autonomous session length | Previous agent capabilities | 6+ hours without human input, a 10x improvement | The case study |
| Testing | Computer-use models on the same workflow | 3x faster and 10x more cost-effective | The case study |
| Developer effort | Weeks of developer time | A single afternoon | Amjad Masad, CEO and co-founder of Replit |

The comparison makes more sense against the problem Replit set out to solve. AI had sped up the writing of code, yet non-engineers remained shut out of environment setup, deployment configuration, cross-file debugging and infrastructure management. Replit's answer was an agent that owns the whole cycle, which called for a model able to hold a complex project in working memory for hours.

Agent 4 accordingly does more than write code. It divides requirements into tasks, designs database schemas and APIs, implements frontend and backend features, integrates third-party services and tests what it built. Testing uses Claude's vision capabilities in addition to unit tests: the agent observes the app in a browser, clicks through its interfaces, checks form submissions and API endpoints, and traces bugs to their root cause before fixing them.

Teams from Zillow to Duolingo deploy Agent 4 to ship internal tools. Masad gave a further example: "AllFly rebuilt their entire application in days."